**Letting a user choose several plain values in MCP**

To offer several selections from values that need no display titles, a Model Context Protocol (MCP) elicitation enum schema uses an array type:

```json
{
  "type": "array",
  "minItems": 1,
  "maxItems": 3,
  "items": {
    "type": "string",
    "enum": ["Red", "Green", "Blue"]
  }
}
```

Only `type` (always `"array"`) and `items` must be present. `minItems` and `maxItems` are optional numbers that cannot go below 0, `title` and `description` are also optional, and no other properties are permitted. SEP-1330, created 2025-08-11 and now kept as a historical record, calls this definition `UntitledMultiSelectEnumSchema` in its proposed meta-schema.